Anthropic's Haiku coding block is a replacement system prompt for the beta advisor tool, through which an executor model doing a task consults a stronger advisor model. Use it when a Haiku executor such as Claude Haiku 4.5 runs predominantly coding or write-task workloads. It takes the place of the two standard suggested blocks, one covering when to call the advisor and one covering how to treat the advice. For workloads that mix coding with substantial lookup or retrieval, keep the standard blocks, or gate the swap on a workload-type signal you already compute.